**Previewing a deletion before it happens**

Ben, a wedding photographer, wants a skill that clears duplicate images from his archive. The script works, but deleting is permanent. His current safeguard is a yes/no question at the terminal, which an agent cannot answer, since agents run in non-interactive shells.

Agent Skills scripts can handle this with flags. For destructive or stateful operations, a `--dry-run` flag lets the agent preview what will happen. Authors should also consider safe defaults: whether a destructive operation ought to require an explicit confirmation flag such as `--confirm` or `--force`, or some other safeguard suited to the level of risk.

Ben judges the risk to be high and gives his own script both flags:

```bash
python3 scripts/dedupe.py --dry-run
python3 scripts/dedupe.py --confirm
```

His first command previews the removals, and his script deletes files only when the second flag is present.